The 30 percent figure for token growth from Claude Haiku 4.5 to Claude Haiku 5.5 is an approximation and not a fixed conversion rate. How many additional tokens the newer tokenizer produces depends on the content of the text being tokenized. Multiplying an old Claude Haiku 4.5 count by 1.3 gives only a rough estimate, so prompts should be recounted for Claude Haiku 5.5 when the actual number matters.